REVIEW.md in anthropics/anthropic-cli, the `ant` CLI's repository, treats as Important a new runtime check of an API response, including a model's tool input, or a new runtime type check of input the caller's types cover, where the code could go on without it. A clearer error for a value that would fail anyway, idiom and robustness are not reasons. Exempt are null checks on optional values, values that decide a security or permission question, a tool runner parsing a model's tool input into the tool's declared type, and reading into a possibly non-object error body where the read would otherwise throw, with its fields passed through as-is.